To get an explanation of a shift in this week's activation funnel from Claude Cowork, ask for four things in order. Open with "Find the anomaly in this week's activation funnel." Then have Claude segment "by plan, platform, and signup source" until the driver is isolated, check that driver "against what shipped in the same window," and write the "what happened and why" narrative "with the two charts that prove it." Together these requests make up the prompt in Claude Academy's "Metrics deep-dive to narrative" use case.